**Why migration agents cannot change their own rules**

An agent whose work is judged against a set of rules should not be able to loosen those rules. Anthropic's Claude Code Migration Kit puts this as "the graded party does not relax its own grader." In practice, the agents that implement, review and fix code during a language migration may cite the migration rulebook but never modify it inside a loop. Proposed changes wait in a queue for the human, and they take effect between batches. The kit's CLAUDE.md states this as its rule that the rulebook is read-only inside any loop.